**Roster of models and platforms for streamed thinking summaries**

Twenty Claude models support streaming thinking summaries, the feature that sends a summary of Claude's thinking to the client as it arrives, followed by the answer. Grouping the model IDs by family makes them easier to remember.

| Family | Version 5 IDs | Version 4 IDs |
|---|---|---|
| Opus | `claude-opus-5-6`, `claude-opus-5-5`, `claude-opus-5` | `claude-opus-4-8`, `claude-opus-4-7`, `claude-opus-4-6`, `claude-opus-4-5-20251101` |
| Sonnet | `claude-sonnet-5-6`, `claude-sonnet-5-5`, `claude-sonnet-5` | `claude-sonnet-4-6` |
| Haiku | `claude-haiku-5-5` | `claude-haiku-4-5-20251001` |

Opus accounts for seven entries, Sonnet for four and Haiku for two. Two of the version 4 IDs end in a date, `claude-opus-4-5-20251101` and `claude-haiku-4-5-20251001`, and the date is part of the ID as listed.

The remaining seven belong to two other families. Fable contributes `claude-fable-5-2`, `claude-fable-5-1` and `claude-fable-5`. Mythos has the matching trio of `claude-mythos-5-2`, `claude-mythos-5-1` and `claude-mythos-5`, plus `claude-mythos-preview`.

The platforms number seven, and the feature's status is stable on all of them:

- the Claude API
- Claude Platform on AWS
- Amazon Bedrock
- Amazon Bedrock (bedrock-runtime)
- Claude Models on Google Cloud (Anthropic managed)
- Claude Models on Google Cloud (Google managed)
- Microsoft Foundry

Amazon Bedrock and Google Cloud each appear twice because each has two separately listed variants, and none of the seven is marked beta. The model list and the platform list both describe the feature. Together they do not say which models a given platform offers.